Counting decryption entries will not reliably tell an organization how many times Anthropic personnel read its content. During operation, keys are cached for short periods, and an individual human read may therefore leave no distinct decryption entry. This caveat applies to organizations that enable customer-managed encryption keys (CMEK) alongside Access Transparency. The log in question is the cloud KMS (key management service) audit log, whether CloudTrail, Cloud Audit Logs, or Azure Monitor, which records key use and is not a per-read record.